# Troubleshooting: Claude administration behaves differently after early January 2027

Several Claude Platform changes dated January 5 and January 7, 2027 affect people who administer organizations. Check these before assuming that your automation has a bug.

**Symptom: a script that invites members with an API key stopped working.**
Since January 7, 2027, sensitive actions are blocked for API keys by default in a Claude Console organization. Inviting members is one such action, so a key under the default setting can no longer perform it.

**Symptom: a runbook says that admins cannot be managed through the Admin API.**
The runbook may be out of date. From January 7, 2027, the Admin API is able to manage admins in most Claude Console organizations. The word "most" matters, because the capability does not cover every organization.

**Symptom: a member still has the earlier version of a plugin after a Git sync.**
This can be expected behavior for member-owned plugins. As of January 7, 2027, an update synced from Git can wait for its content scan, and the member keeps the version they already have during that wait.

**Symptom: saved instructions are missing for certain members in Compliance API results.**
Look at which endpoint you called. The Compliance API's user preferences endpoint, which is in beta, has withheld some members' saved instructions since January 5, 2027. An absent value from that endpoint therefore does not show that the member saved no instructions.